Decommissioning a single host while a second host continues to serve the same Claude Enterprise MCP tunnel calls for removing one cluster or host, and the tunnel itself stays. A suspected compromise has its own path too, which is responding to a compromised MCP tunnel. In either situation, the full tunnel removal procedure is the wrong choice.